Discussing the big questions in AI and society, and giving students room to show and talk through what they have built with Claude, is the work of one track in Anthropic's Claude campus program. Master's students from STEM or humanities fields lead it, chosen from applicants who care about AI benefiting education and society. The role also includes a visit to Anthropic's office and a connection to the global ambassador community. That track is Claude Campus Conversations.